**Remote Control and account changes**

Remote Control in Claude Code got two account-related changes in version 2.1.340 on December 8, 2026. First, it was changed to stop when the computer signs in to a different account. Second, in the desktop app, it was changed to start without earlier messages that belong to another account. The second change was specific to the desktop app.